An overnight code-migration job is spending faster than the engineering manager likes, and she asks the developer to tighten its limit while the job is under way. The job is a session in Claude Managed Agents (beta) that was created with a `budget`, a cap on spending. The budget's amount is in cents, so "500" is $5.

UpdateSession (`POST /v1/sessions/{session_id}`, or `client.Beta.Sessions.Update` in Go) can move the cap either lower or higher. The new value must exceed the list cost that the session has already consumed. Suppose the cap is "3000" ($30) and the session has consumed $12: a new cap of "1500" ($15) satisfies the rule, while "1000" ($10) does not. Changing the cap works only for a session that has a budget, since one can never be added after creation. Raw HTTP needs `anthropic-beta: managed-agents-2026-04-01`.